**A local recording privilege request, stage by stage**

The Windows local recording guide in the Zoom plugin's meeting-sdk skill (anthropics/knowledge-work-plugins) shows how an app built on the Zoom Meeting SDK asks for the privilege to record and learns the answer.

**Setup.** The app works through `IMeetingRecordingController`, the SDK's recording interface. It registers a listener with `SetEvent(IMeetingRecordingCtrlEvent*)`. The same controller offers `IsSupportLocalRecording()` and `CanStartRecording(bool, unsigned int)` for checking whether recording is possible.

**The request.** An app without permission calls `RequestLocalRecordingPrivilege()` on the controller.

**The host's side.** A host who receives the request gets `onLocalRecordingPrivilegeRequested(IRequestLocalRecordingPrivilegeHandler* handler)`. The handler reveals who asked through `GetRequesterId()`, and the host answers with either `GrantLocalRecordingPrivilege()` or `DenyLocalRecordingPrivilege()`.

**The result.** The outcome of the request reaches `onLocalRecordingPrivilegeRequestStatus(RequestLocalRecordingStatus status)`. Its values include `LocalRecordingRequestStatus_Granted`, `LocalRecordingRequestStatus_Denied` and `LocalRecordingRequestStatus_Timeout`.

**The privilege change.** A different callback, `onRecordPrivilegeChanged(bool bCanRec)`, fires when the user can now record or has lost that ability. The guide's example listener is constructed with an optional `std::function<void()>` permission callback and invokes it when `bCanRec` is true:

```cpp
if (bCanRec && m_onPermissionGranted) {
    m_onPermissionGranted();
}
```

Here `m_onPermissionGranted` is the member that stores the constructor's callback.

**Recording.** The controller's other two methods, `StartRecording(time_t&)` and `StopRecording()`, begin and end the recording itself.